"Accessing Claude with the API" opens the Claude Academy course "Claude with Google Cloud's Vertex AI". The module has nine lessons: Accessing the API, Vertex AI Setup, Making a request, Multi-turn conversations, System prompts, Temperature, Response streaming, Controlling model output and Structured data. A Quiz on accessing Claude with the API follows the lessons and ends the module.